Training of Claude models at Anthropic leaves enterprise data out unless explicit permission has been given. Anthropic states this to organizations considering Enterprise Frontier Safeguards (EFS), its beta Zero Data Retention (ZDR) arrangement with customer-owned storage. The condition is permission that is explicit, so without it Anthropic does not train Claude models on the organization's enterprise data.